**How far back does the compaction history count when Claude decides whether a thinking block is still valid?**

Only as far back as the moment the thinking block was produced. On models with preserved thinking, which check thinking against the conversation it came from, compactions that predate a thinking block don't count against it. Take a conversation compacted at turn 20, where Claude then produces thinking at turn 25. That thinking is bound to the compaction block already in place. It stays valid through a later compaction provided the conditions are met: a model with preserved thinking runs the compaction, the kept turns directly follow the summarized messages unchanged, and `system` and `tools` stay the same. This is part of the Claude API's compaction beta, header `compact-2026-09-04`.